An internal admin tool at a warehouse-training company needs a button that updates which bucket and key a client supplied for its stored Claude data. The developer building it has two questions: which credential the button should use, and why a trial call came back as 404.

The button calls the data controls API (beta), which sets an end customer's own key and bucket on their user profile for Enterprise Frontier Safeguards (EFS, in beta) on Claude Models on Google Cloud (Google managed). Updating those settings takes the access token of a user or a service account that has the admin role in the platform's Anthropic organization, meaning the training company's organization. Either kind of identity works, provided it has that role. When the calls return a 404 error, the next step is to ask the company's Anthropic account team.